**Q: Before the On-Call Kit digs through our incident history, do we get a say in what it reads? And what do we have in hand when it finishes?**

A: You do get a say. The Mine phase (Phase 1) of Anthropic's On-Call Kit opens with a scope-consent message that states exactly which sources it will read, and exclusions are honored. When the phase ends you have your failure classes, playbook drafts tagged with provenance, a seeded `lessons.md`, an alert-coverage report, and any routing conflicts or bus-factor findings. A provenance tag is an annotation saying how many incidents support a mined claim, such as `(seen 2×, unverified)`. All of these outputs are proposals, and nothing is installed at this stage.